A debate club's practice coach runs on Claude, and a second model grades each rebuttal. Budgeting for nightly tests, the developer hard-coded a token rate and counted only the coach's own calls.

Evals in the `/claude-api build-eval` layout leave cost out of the runner script entirely. `cost_usd` is derived afterward from each `results.jsonl` row's `model` × `usage`, plus `judge_model` × `judge_usage` when those fields are present. Cache writes are priced at 1.25× the input price. The full viewer does the calculation when it is on disk; otherwise it is worked out at reporting time.

The runner's job is to record those fields, taking `model` from the response. A model swap then can't carry a stale rate. For model-graded evals the judge fields matter, since up to half the real cost is invisible without them.